If the address saved in Zoom Marketplace does not point to the server running a Team Chat chatbot, Zoom's POST requests never reach the handler. Checking that the Marketplace URL matches the server, for example a development address like `https://abc123.ngrok.io/webhook` or a production one like `https://yourdomain.com/webhook`, is the recommended fix. The Team Chat webhook guide of the Zoom plugin in anthropics/knowledge-work-plugins files this problem under "No webhooks received", with "Wrong endpoint URL" as its cause.